**Which models can hand a conversation to Claude Mythos 5.2 without the earlier reasoning getting thrown away?**

Claude Mythos 5.2 and Claude Fable 5.2 read each other's thinking blocks, and both also read blocks from:

- Claude Fable 5.1 and Claude Mythos 5.1
- Claude Fable 5 and Claude Mythos 5
- Claude Opus 5.5, Claude Sonnet 5.5 and Claude Haiku 5.5
- Claude Opus 5 and earlier Opus, Sonnet and Haiku models

Moving a conversation from any of these onto either 5.2 model counts as an upgrade: the replayed blocks are kept and fed to the model. This works on every platform that offers both models in the switch, Amazon Bedrock and Microsoft Foundry included. Account rules are separate, so a block tied to another, unlinked account can still be left out.